Tomasz runs a script that sends the same long product catalog to the Claude API with a new question every twenty minutes. He marked the catalog for reuse, but each run seems to process it from scratch. A colleague whose chat tool resends its content every few seconds has no such trouble.

The cause is the lifetime of Claude's prompt cache, the store of processing work that follow-up requests can reuse. By default the cache lives for 5 minutes, so prompt caching helps only when the same content is sent again within that time. Many applications do repeat content that quickly, but Tomasz's twenty-minute gap is too long. He can group his questions so that they arrive within 5 minutes, or he can use the 1-hour cache duration. The longer duration comes at a higher cache-write price, meaning that storing the work costs more.